**Q: I want to build a bot that transcribes Zoom calls with AI while they're happening. Which approach does the Zoom plugin for Claude suggest?**

It suggests Pattern 4, REST API + RTMS. The partner-built Zoom plugin in the anthropics/knowledge-work-plugins repository has a guide, "Retrieve Meeting Details and Subscribe to Events", which describes this pattern as bot-based real-time media and events. RTMS is the Zoom channel that delivers a meeting's live media and events over a WebSocket.

The guide recommends the pattern for AI transcription, translation and sentiment analysis, for meeting recording bots, for real-time processing of audio and video streams, and for compliance monitoring. Two of the plugin's skills are chained in order: `zoom-rest-api` → `rtms`. The first retrieves the meeting details, and the second handles the live stream.